Product tags for an online furniture shop are short, and the developer generating them in C# figures no reasoning is needed. She sends `ThinkingConfigDisabled` to Claude Opus 5.6, receives a 400, lowers the effort level and receives another.

Thinking is always on for Claude Opus 5.6, Claude Sonnet 5.6 and Claude Opus 5.5. On these three, `ThinkingConfigDisabled` returns a 400 at every effort level, and a thinking budget returns a 400 too. In the Anthropic C# SDK the fix is to omit `Thinking`, which is equivalent to sending `ThinkingConfigAdaptive`, the mode where the model decides how much to think. With `client` as an `AnthropicClient`:

```csharp
var response = await client.Messages.Create(new MessageCreateParams
{
    Model = "claude-opus-5-6",
    MaxTokens = 16000,
    Messages = [new UserMessageParam { Content = "Suggest five tags for an oak side table." }]
});
```

Depth on these models is adjusted through `OutputConfig.Effort`.